The Zite plugin for Claude lists 19 tools on its Claude marketplace page. Sorted by name, three concern databases, four concern tables, three concern fields, and nine concern records. The nine record tools include `aggregate_records` for aggregations and two bulk operations, `bulk_create_records` and `bulk_update_records`. The list opens with `list_databases` and closes with `bulk_update_records`.